Exhaustive research goes to competitors that directly threaten the drug under study. One group is drugs approved in the indication and in current use that patients could receive instead, regardless of mechanism, with approved generics and biosimilars counted alongside the originator; older generics usually tried first are left out unless target or mechanism is shared. Others are Phase III or under-review programs in the indication, active same-target programs at any stage, marketed same-mechanism drugs (target-specific standard of care), and same target or mechanism class programs further ahead. Together they form threat Level 1 in asset-comps, a skill in Anthropic's anthropics/life-sciences repository.